**Q: Which model strings should I put in a Claude Cookbooks example? I have some old code with a long date on the end of the model name.**

Drop the dated one. The CLAUDE.md file in anthropics/claude-cookbooks says to use current Claude models and lists these IDs:

- Opus: `claude-opus-5-5`
- Sonnet: `claude-sonnet-5-5`
- Fable: `claude-fable-5-1`
- Haiku: `claude-haiku-5-5`

Its rule is to always use the non-dated alias and never a dated model ID such as `claude-sonnet-4-5-20250929`. For the latest versions, it tells contributors to check platform.claude.com/docs. Bedrock is handled separately: its model IDs follow a different format, and integrations that only go through InvokeModel do use a dated form. The `/model-check` slash command validates Claude model references in the repository.